A JPEG, PNG or WebP photo (`image/jpeg`, `image/png`, `image/webp`) of at most 100 MB can move from a user's machine into Canva and come out as an `asset.id`. It starts with `POST /asset-uploads`, carrying `types` and `name_base64`, the base64-encoded filename. Canva replies:

```
{ "job": { "id": "<job_id>" }, "upload_url": "<presigned_s3_url>" }
```

Raw file bytes go to that URL with `PUT`, and polling `GET /asset-uploads/{job_id}` until `status == "success"` yields the asset's ID. The canva-creator skill in Anthropic's small-business plugin documents this sequence as asset upload.